A script can approve its own tool call in Claude Managed Agents if it can use an API key, a Claude API access token or a self-hosted worker's cloud credentials, which is why those must stay beyond its reach. The risk follows from how the Python reference custom tool loop decides: whichever `user.tool_confirmation` for a call is processed first counts, whoever sent it. That same rule is useful elsewhere, letting another client or a previous run of the process give approval and letting an allow end a prompt that remains open.